After months of testing, a startup founder named Ravi is ready to open his ticketing app to paying customers. His trial deployments on AWS were small, and he wants the live version to have redundancy that those trials lacked.

Ravi has to ask for this explicitly. The Deploy on AWS plugin in the Claude plugin marketplace defaults to minimal, dev-sized configurations. For production workloads, the user specifies "production-ready" to get multi-AZ, redundant configurations instead. Multi-AZ means that the setup spans more than one AWS Availability Zone. Ravi can add the phrase to the prompt that triggers the plugin's deploy skill:

```
deploy to AWS, production-ready
```

Without "production-ready", a plain "deploy to AWS" gives him the default minimal setup.